A git URL pointing at a repository of `acme-corp` is caught when Claude Code blocks that owner with `acme-corp/*`, yet the same wildcard doesn't admit it when used to allow the owner. Letter case splits the same way: blocking ignores the owner's capitalization, while allowing requires it to match. The broad behavior, covering every spelling that resolves to the same github.com repository, belongs to `blockedMarketplaces`. The narrow one, accepting only the `owner/repo` form, belongs to `strictKnownMarketplaces`. Both describe owner-wildcard `github` marketplace entries, which need Claude Code v2.1.223 or later.